# Briefing for Mod Authors: Patterns in Replay Theater

**Subject.** Replay Theater is an example Claude Code mod in anthropics/claude-code-playground. A mod is a plugin with a hooks module that can change what Claude Code does and draw its own interface. This one captures each Edit, Write and MultiEdit call during a turn, storing the file along with the text before and after, so that the user can review the edits later. Claude Code 2.1.280, on which it was built, has no MultiEdit tool, so that path is untested.

**Observing without interfering.** The mod records from the `tool.call` hook and always passes the call on with `next(e)`. Its README says that it only watches, and that it never blocks, changes or delays an edit.

**Grouping by turn.** The `turn.start` and `turn.complete` hooks group the work by turn, and subagent turns are skipped. Edits made by subagents are included in the main turn's replay.

**Adding a command.** The slash command `/replay` is registered from `session.start` and handled in `command.run`.

**Drawing the interface.** Review happens in a `Pane` with `Button` elements and hotkeys. If the terminal cannot place a pane, the mod falls back to the `AbovePrompt` band, which is the area above the prompt. That fallback is untested, because both widths the builders tried (80 and 120 columns) placed the pane.

**Handling keyboard focus.** A pane only takes the keyboard while nothing else holds it. Pressing the Replay button in the band leaves the band holding the keys. To get around this, Replay Theater hides the band and waits briefly before it opens the pane.